Amira, Amira Learning's AI reading tutor, uses Claude for reading comprehension in three ways described in Anthropic's case study. The first is generating comprehension dialogues, in which Amira asks students questions about passages they have read, focusing on skills aligned with educational and state standards. The second is content analysis, which matches specific comprehension skills with appropriate passages. The third is creating instructional content: questions, hints and response pathways.